A neuroscience graduate student has settled on a project he likes, but he fears that it is either too broad or already done by someone else. He doesn't know how to frame a search that would tell him.

Phase 4 of the Intuition Pumps workflow, called Literature Integration, handles this within the scientific-problem-selection skill of Anthropic's Bio-Research plugin. Its purpose is to ensure that the idea has appropriate scope and hasn't been thoroughly explored. The skill tells Claude to ask the user two things. The first is which 2-3 key questions or gaps the idea addresses. The second is what should be searched in PubMed to understand the current state of the field, to identify related approaches, and to find empirical knowledge from adjacent domains that could inform the approach.